Two agents share the work at a secondhand furniture marketplace, both on Claude Managed Agents. The listing writer runs on Claude Sonnet 5.5, and the category tagger runs on Claude Haiku 4.5. A new hire drafting the team's architecture notes writes that in both agents the model decides for itself how much to reason.

The note holds for only one of them. Managed Agents uses adaptive thinking, where Claude determines whether and how much to think, on every model except the Claude 4.5 models. Those run with extended thinking, in which Claude thinks against a token budget, and Managed Agents fixes that budget.

The corrected notes list adaptive thinking for the Claude Sonnet 5.5 listing writer and extended thinking for the Claude Haiku 4.5 tagger. No setting on the tagger switches it over, since an agent has no `thinking` field.